A newsroom's background-research agent on Claude Platform must hand over notes before an edition closes. Its developer uses a task budget, the token allowance shared across the loop that the model watches count down, and lowers the number mid-run whenever the deadline gets close.

Two properties of task budgets work against this. A budget counts tokens, so it limits seconds only indirectly. Changing it partway through a task also invalidates the prompt cache, and uncached input tokens add to the time before the first token arrives.

The budget should be chosen before the task starts and left alone. For the deadline, the matching limits are counted in seconds: a task timeout enforced by the application's code, paired with the elapsed time shown to the model. The timeout holds when a call stalls, and the clock lets the model pace itself toward an answer.